Kwame is writing help text for his company's internal assistant, which runs on `claude-haiku-4-5` through the Anthropic API. His draft says that Claude picks a finished answer and sends it, and a reviewer has flagged the line as wrong.

Claude builds the answer step by step in the generation stage, the last of four processing stages. By then, the input has become contextualized embeddings: lists of numbers that represent each word's meaning, adjusted for the surrounding words. These pass through an output layer that calculates a probability for each possible next word. For "What is quantum computing?", an illustrative spread includes 30% for "Quantum", 23% for "Great" and 19% for "Are".

After selecting a word, Claude adds it to the sequence and repeats the entire process for the next word. Kwame rewrites his line to say that the reply is produced one word after another.